# Code review: porting a review bot's prompt to Claude Sonnet 5

**Change under review.** A pull request moves a single-pass review bot from an earlier Claude model to Claude Sonnet 5 and leaves this prompt untouched:

```text
Review this diff. Be conservative, don't nitpick, and only report high-severity issues.
```

The author notes that recall (the fraction of known bugs reported) fell in the eval run and asks whether the new model is worse at finding bugs.

**Comment 1: on the eval result.** I would not read this as a regression. A harness tuned for an earlier model might show lower recall at first on Claude Sonnet 5, and the likely explanation is the harness. Precision typically rises while measured recall can fall, even though Claude Sonnet 5 is better at finding bugs underneath.

**Comment 2: on the prompt line.** All three instructions here are ones that Claude Sonnet 5 might follow more faithfully than earlier models did. The depth of investigation can be the same, with fewer investigations turning into reported findings. The model might identify a bug, decide that it falls short of "high-severity," and leave it out. Lower-severity bugs are the most affected.

**Comment 3: requested change.** This bot posts straight to the pull request, and we do want it to filter in that one pass. Swapping in "important issues" would be just as vague. Please state a concrete threshold:

```text
Review this diff and report any bugs that could cause incorrect behavior, a test failure, or a misleading result; only omit nits like pure style or naming preferences.
```

With this wording Claude Sonnet 5 has a rule for what to report and a short list of what it may drop.